# Decision Guide: Changing or Removing a Flipsnack Collection from Claude

The Flipsnack connector for Claude marks three operations on flipbook collections as destructive: updating a collection, replacing its reader permissions and deleting it. Claude asks before it runs any of them. This guide matches a goal to the right operation.

**You need to find the collection first.** The connector lists and searches collections by status, folder or keyword. It can also open any collection's full details, which include its direct link.

**You want to change how the collection is described or displayed.** Use an update. It covers the title, description and visibility, plus display settings such as background color, auto-flip, password, controls and the player's look and feel. Expect Claude to ask before applying it.

**You want to change who can read a private collection.** Work with its list of allowed readers. The connector can view that list or replace it. Replacement is the operation marked as destructive, so Claude checks with you first.

**You want the collection gone.** Delete it. The collection moves to the Flipsnack trash, and it can be restored from there. Deletion still carries the destructive marking, so Claude asks before moving anything.

| Goal | Operation | Marked destructive |
|---|---|---|
| New title, visibility or display settings | Update | Yes |
| Different readers for a private collection | Replace reader permissions | Yes |
| Remove a collection | Delete (to trash, restorable) | Yes |